**Q: I already connected my Google Drive in claude.ai. Doesn't that mean Claude Tag can use my Drive for everybody in our team channel?**

No. The Google connector that an admin adds to Claude Tag calls Google's HTTP APIs, and it is separate from the personal connectors that members set up in claude.ai.

Your own Google connector applies in one-to-one DMs with Claude. Claude can also use it in a channel, with two conditions: the task has to be your own, and you have to allow it first. For the whole channel to ask about Drive documents, calendar events, or email, an admin needs to add the shared Claude Tag Google connector and have it on in that channel.